**Skipping permission prompts in Claude Code**

The permission mode in which Claude Code skips permission prompts is `bypassPermissions`, and the command line offers two equivalent ways into it. One is `--permission-mode bypassPermissions`; the other is the flag `--dangerously-skip-permissions`, as in `claude --dangerously-skip-permissions`. Anyone combining it with `--bg` to start a background agent should know that the session remains in this mode after the supervisor restarts it.